# Worked example: a customized Docker Compose stack of self-hosted Claude Managed Agents on 0.14.0

An operator runs self-hosted Claude Managed Agents 0.14.0 on Docker Compose and is moving to 0.20.0. The stack uses the egress gateway through an extra Compose file, mounts some files of its own, has the custom project name `agents`, and serves clients on other machines. This example follows the Compose-specific work.

**Two changes to plan for.** Releases after 0.15.0 use different Compose paths, so the operator updates the earlier paths. Without that edit, the new stack wouldn't find the mounted files. Releases after 0.14.0 also listen on port 8400 only at `127.0.0.1`, so the remote clients need a TLS proxy on the Docker host.

**Terminal setup.**

```bash
unset ANTHROPIC_BASE_URL ANTHROPIC_API_KEY ANTHROPIC_AUTH_TOKEN
export COMPOSE_FILE=docker-compose.yml:docker-compose.egress.yml
export COMPOSE_PROJECT_NAME=agents
```

The `unset` line matters because Compose would hand those three values to the server, and the server would use them for model calls. `COMPOSE_FILE` lists every file, the base `docker-compose.yml` included. A `docker-compose.override.yml` would go in the list too if the stack had one.

**Stopping sandboxes.** With clients stopped and no session running, the operator gives idle sandboxes time to save their memory store files. The wait is the value of `CMA_SANDBOX_MAX_IDLE` in the old `.env` plus 1 minute. This stack uses the default, so the wait is 2 minutes. Then, from the old Compose directory:

```bash
docker compose stop sandbox cma-egress
```

`cma-egress` appears because the egress gateway is in use. The other services stay up, since the backup that follows needs the stack's database.